A pediatric allergist plans to hand out gift cards after study visits but hasn't decided whether they go to the children or their parents, or how much to write about it. The NIH/FDA protocol template in Anthropic's Clinical Trial Protocol skill spells out what Section 5.5, "Strategies for Recruitment and Retention," should address if participants are compensated or given incentives such as vouchers or gift cards. The protocol should describe the amount, form and timing of compensation in relation to study activities, covering both financial and non-financial incentives. It should also describe who receives the incentive when that isn't the participant. For minors, it states whether the minor or the parent/guardian gets it. For incapacitated adults, it states whether payment goes to the participant or to a legally authorized representative or guardian. She must choose the recipient and record that choice.